**Is the sandbox a safe place for a file that can never get out?**

*We have a file the agent would find handy, but its contents absolutely cannot end up anywhere else. Can I lock the environment down and load it?*

Don't load it. The security settings in Claude Managed Agents (beta) lower risk but do not remove it, so data that must never leave the sandbox should not be placed there.

One exit stays open regardless of network limits: an agent can put data it is allowed to read into its own reply or its tool output. If the agent can read the file, the contents can appear in what the agent returns. Decide what goes into the sandbox on that basis.